A greyed-out Team plan option calls for two checks: the right account and admin permissions. A failing discount link calls for a sequence: after approval, log in with the verification email and apply nonprofit pricing, and if that still doesn't work, empty the browser cache and retry in incognito mode or ask Anthropic support. Both remedies apply when setting up Claude for nonprofits.